# Timeline: one chat's cost code, seen through the Compliance API

A tag is a key-value pair, such as a cost code, that a user sets on a claude.ai chat outside any project. Tags are available to eligible Claude Enterprise organizations, and users can also tag local and remote sessions. List chats and Get chat messages report the current value of each chat tag in a `tags` object. The steps below follow one chat in an eligible organization.

| Step | Event | `tags` | `claude_chat_tags_updated` recorded? |
| --- | --- | --- | --- |
| 1 | The chat has no tags yet | `{}` | No change to record |
| 2 | The user sets a cost code | `{"cost_code": "CC-4410"}` | Yes |
| 3 | The chat moves into a project | `{}` | No |
| 4 | The chat moves out again | `{"cost_code": "CC-4410"}` | No |
| 5 | The user deletes the chat | `{}`, with `deleted_at` set | Not a tag edit |

At step 2 the chat's `updated_at` might stay as it was, so an export that refreshes chats by `updated_at` can overlook the new code. The `claude_chat_tags_updated` activity in the Activity Feed is what reports the edit. It carries the `tkey_`-prefixed IDs of the changed keys without key text or values, so the value is read from `tags`.

Steps 3 and 4 alter `tags` with no such activity. While the chat is in the project, `tags` hides the chat's own tags and never substitutes the project's.

Three of the five rows show `{}` for three different reasons. An organization that isn't eligible for tags sees `{}` as well, and these cases are examples, not a closed list. The field is never `null`.